# Operator's log: second cluster of a Helm MCP tunnel moves to a new CA

Context: a Claude Enterprise MCP tunnel on Helm that uses our own certificate authority (CA) and key. An Owner has already added the new CA to the tunnel. These steps repeat in every cluster, and cluster one is done. The install is named `mcp-tunnel`; an install with a different name substitutes its own.

**Entry 1.** `tunnel-ca` is taken, so the new Secret is `tunnel-ca-2`. I ran this from the directory with the new `ca.crt` and `ca.key`:

```bash
kubectl -n mcp-tunnel create secret generic tunnel-ca-2 \
  --from-file=ca.crt --from-file=ca.key
```

**Entry 2.** I wrote down the current `certificates.caSecret` value, then changed it to `tunnel-ca-2`.

**Entry 3.** I forced setup at the recorded chart version and digest. The new certificate enters service here, and `helm rollback` won't undo it. An Argo CD install would run one full sync with `setup.skip: false` and then restore `true`.

```bash
helm upgrade mcp-tunnel \
  oci://us-docker.pkg.dev/anthropic-public-registry/charts/tunnel:<chart-version>@<chart-digest> \
  -n mcp-tunnel \
  -f values.yaml \
  --set setup.force=true
```

**Entry 4.** I checked the stored certificate against the new `ca.crt`, in the same directory as entry 1. The `&&` chain restarts the deployment only when verification succeeds.

```bash
kubectl -n mcp-tunnel get secret mcp-tunnel -o jsonpath='{.data.tls\.crt}' | base64 -d |
  openssl verify -no-CApath -no-CAstore -CAfile ca.crt &&
  kubectl -n mcp-tunnel rollout restart deployment/mcp-tunnel &&
  kubectl -n mcp-tunnel rollout status deployment/mcp-tunnel
```

No `OK` appeared. I revoked nothing, corrected the setup error and repeated the issuing step. The old Secret name from entry 2 stays in the records exactly as first written.

**Entry 5.** The check printed `OK`. I waited for the rollout to end and for `kubectl -n mcp-tunnel get pods -l app.kubernetes.io/component=gateway` to show no old pod.